# Troubleshooting: Values That Seem Missing from a Claude Messages API Response

These entries cover parsing mistakes made after a successful call to `POST /v1/messages` on the Claude Messages API. They refer to this excerpt of the sample 200 response for `claude-opus-5-5`:

```json
{
  "content": [
    {"citations": null, "text": "Hi! My name is Claude.", "type": "text"}
  ],
  "diagnostics": null,
  "stop_details": null,
  "stop_reason": "end_turn",
  "stop_sequence": null,
  "usage": {
    "inference_geo": "global",
    "service_tier": "standard",
    "speed": "standard"
  }
}
```

**Symptom: printing `content` shows brackets and braces instead of a sentence.**
The generated reply is delivered as an array of blocks. Open the block whose `type` is `"text"` and read its `text` key, which yields "Hi! My name is Claude." in the sample. The block's remaining key, `citations`, is `null` there.

**Symptom: a strict parser rejects `null` in the stop fields.**
Null values occur in a successful response. The sample pairs `"stop_reason": "end_turn"` with `null` for `stop_sequence`, `stop_details` and `diagnostics`. The parser should accept `null` for those three fields.

**Symptom: `service_tier`, `speed` or `inference_geo` cannot be found at the top level.**
All three belong to the `usage` object. Read them as `usage.service_tier`, `usage.speed` and `usage.inference_geo`.

**Symptom: code that converts every `usage` value to a number fails.**
The `usage` object carries more than token counts. In the sample, `inference_geo` is the string `"global"`, while `service_tier` and `speed` are each the string `"standard"`. Select numeric fields such as `input_tokens` and `output_tokens` by name instead of looping over the whole object.